**Q: So in the Zoom plugin's Whiteboard MCP reference, every tool that creates or updates something comes with a schema warning?**

Correct. In the Whiteboard MCP tools reference of the Zoom plugin, a partner-built plugin in Anthropic's knowledge-work-plugins repository, all six create and update tools carry the same note: "Available on the Whiteboard MCP surface; validate request schema before use." The six are:

- `create_a_whiteboard`
- `create_a_whiteboard_by_script`
- `create_a_whiteboard_for_brainstorming`
- `create_a_whiteboard_for_meeting_summary`
- `create_a_whiteboard_for_strategy_analysis`
- `update_a_whiteboard_metadata`

Only `list_whiteboards` and `get_a_whiteboard` go without that warning. The reference marks those two as covered by the read workflow in the plugin's guide.